### `skills.skillFrontmatter` (TypeScript Agent SDK)

`skills.skillFrontmatter` is an array in the TypeScript Agent SDK's `getContextUsage()` response that attributes the tokens of Claude Code's skill listing to each included skill. Despite the field's name, a per-skill count measures the skill's listing entry as Claude Code actually sends it, and that entry can be shorter than the skill's full frontmatter. The parent `skills` object is optional.

```typescript
// q is the Query object that query() returned
const usage = await q.getContextUsage();
for (const skill of usage.skills?.skillFrontmatter ?? []) {
  console.log(skill.name, skill.tokens);
}
```